The friendly posture in the `deposition-prep` skill, from the litigation-legal plugin in Anthropic's claude-for-legal repository, covers a witness who is friendly or is counsel's own. For this witness the skill calls for direct-examination style, meaning open questions that let the witness tell the story. It warns that closed leading questions with your own witness are usually improper and undercut credibility with the factfinder.